**Why Claude can keep pausing for a job that never returns**

A deploy check hangs, the application reports after 600 seconds that there is no news, and `claude-opus-5-6` asks to pause once more. Nothing on the Claude Messages API prevents the repeat: each pause gets its own limit, and reaching it doesn't close the async tool call behind it. Setting `max_wait_seconds` to 600 on the wait tool caps only the individual `wait` call. Abandoning the hung check is a separate step, in which the application ends the call early.